An IT lead at a plastics molder has several ways to get data out of an old business system, and he doesn't know which to try first.

The `custom-connector` skill in the Claude for Manufacturing plugin settles the order with a seven-tier access ladder, a ranked list of ways into a system. It works down the ladder in this sequence:

1. Vendor MCP, an MCP server shipped by the system's maker
2. Community MCP
3. A scoped API wrapper
4. A read-only database view
5. A Zapier bridge
6. Screen automation, as a last resort
7. A scheduled export contract

The skill stops at the highest rung that actually works. If the vendor's own MCP server meets the need, no wrapper or view gets built. If nothing in the first three tiers works but a database view does, the IT lead lands on Tier 4 and goes no lower.